**Q: I've run a few expansions, and break-even numbers always depended on the country and the vendor. I take it the claude-for-legal international-expansion skill avoids fixed figures?**

Yes. The international-expansion skill in Anthropic's employment-legal plugin tells Claude not to hardcode four kinds of figures when framing the choice between an EOR (employer of record) and a legal entity: specific headcount break-even points, EOR markup ranges, setup costs and timelines. Its reason matches your experience, since these vary by country and provider. The skill has Claude route those questions to tax/finance and to the EOR provider.